Whether an agent can get a secret through a vault placeholder depends on where its sandbox runs. Claude Managed Agents supports vault `environment_variable` credentials in cloud environments, but not yet when you host the sandbox yourself. An agent in that position can still reach an authenticated API or CLI: the process that reads the session's event stream makes the call with credentials of its own and returns the output. For a self-hosted sandbox, that route is a custom tool executed by the orchestrator.